The Eddie AI plugin, a video editing plugin in the Claude marketplace, lists seven tools whose names begin with the prefix `add_`. In the alphabetical order of its listing, they are:

```
add_break
add_brolls
add_captions
add_comment
add_graphic
add_music_track
add_watermark
```

The names refer to breaks, B-roll (supplementary shots), captions, comments, graphics, music tracks and watermarks.